**Opening the Hello World Zoom App inside Zoom**

To try the Hello World Zoom App on a development machine, a developer opens it from within the Zoom client, since the page falls back to the message "Not running inside Zoom client." when SDK configuration fails. The way in is the client's sidebar, where a click on the app's name launches it. The Zoom plugin's zoom-apps-sdk quick start labels this step Local Test.